The retention overrides 503 has a different fix on each kind of Compliance API endpoint for local sessions (sessions run on users' machines). On the list endpoint, choose between restarting later without the `page` parameter and narrowing the `created_at` window until the request succeeds, then exporting the skipped range separately on a later run. On the retrieve and messages endpoints, the message says `for this session` where the list version says `for this page`. There, skip that session ID, complete the rest of the export, and try the session again on a later run.